Reliable knowledge cutoffs across the current Claude lineup are all later than that of the legacy Claude Opus 4.7. The term means the date through which a model's knowledge is most extensive and reliable. Claude Opus 4.7 has January 2026. Claude Fable 5.2 and Claude Haiku 5.5 have June 2026, five months later. Claude Opus 5.6 and Claude Sonnet 5.6 have October 2026, nine months later than Claude Opus 4.7.